An engineering manager, Kenji, is reviewing a colleague's Claude Code extension and wants a short list of qualities to compare it against. The standard plugin example in the plugin-structure skill of Anthropic's plugin-dev plugin (anthropics/claude-plugins-official) names five key points of its pattern, shown through the `code-quality` plugin. The first is a complete manifest, meaning that `.claude-plugin/plugin.json` carries all recommended metadata fields. The second is multiple components: commands, agents, skills and hooks. Third come rich skills, which include references and examples for detailed information, such as `references/style-guide.md` in the code-standards skill. Fourth is automation, in which hooks enforce standards automatically. The fifth is integration, with components that work together cohesively. In the example, the `/test` command offers to generate tests through the test-generator agent, and the `PreToolUse` hook's prompt refers to the code-standards skill.